# Worked example: Claude drafts Acme's design system in Claude Desktop on 3P

Priya wants the decks that Claude makes in Claude Desktop on third-party (3P) to match Acme's brand, so she has Claude draft a design system, a folder of plain files with the brand's colors, type, logos, and rules. Her app is version 20.10192.0.

She copies Acme's logos, fonts, brand guidelines, and two well-made decks into one folder. From the home screen she starts a conversation and adds that folder with **Project or folder**. She types `/`, chooses the **draft-design-system** skill, and writes: "Draft a design system for Acme from the files in this folder." On her version, **Settings > Design systems > New design system > Using Claude** is another starting point.

Claude writes a new folder and tells her what it assumed and what's missing. She then checks the draft:

- **`README.md`**: She trims it, since Claude reads all of it every time, and confirms that it names each file by path, because Claude locates the other files through it. It lists a skill to follow, but Claude may not always use listed skills, so she writes her key logo rule into the README itself.
- **`fonts/`**: It should hold only `.woff2`, `.woff`, `.ttf`, or `.otf` files that are licensed for sharing.
- **`assets/`**: Logos, icons, and pictures each get a folder, and `.ai`, `.psd`, and `.tiff` files stay out.
- **`components/`**: Acme has no coded buttons yet, and this folder is optional.

From 20.10192.0 on, Claude can also provide the design system as one file, and **Save plugin** on its card adds it under **Settings > Design systems** on the computer. Had her administrator set `userPluginUploadsEnabled` to `false`, neither **Save plugin** nor **Using Claude** would be available. With no button on the card, she would add the folder instead.